**What's the actual attack if the root CA behind our Claude Enterprise MCP tunnel's server certificate also issues certs for other teams?**

Impersonation of your proxy. Someone who holds a connect token for the tunnel, and who can obtain a certificate for your tunnel domain from that certificate authority (CA), can pose as the proxy that sits in front of your MCP servers.

So for the "Your own server certificate" option, dedicate the CA to the tunnel. Create it in your certificate system as a self-signed root CA, make sure it meets every one of the tunnel's CA certificate requirements, and save its certificate as `ca.crt`. An Owner then helps you add it to the tunnel.